# Glossary: paging terms in the Claude Compliance API

**Cursor.** A string from one Compliance API response that tells the next request where to continue. Cursors are opaque, so a client copies them exactly as received.

**`first_id` and `last_id`.** Response values on the Activity Feed and on the chat and chat message endpoints. A client copies one of them into the `after_id` or `before_id` query parameter of its next request.

**`next_page` and `page`.** The other style of paging, used by the directory, project, and session endpoints. The response carries `next_page`, and the client returns that token unchanged as `page`. The resources paged this way are organizations, users, roles, role permissions, groups, group members, projects, project attachments, local and remote sessions, and session messages. A malformed token draws a 400 `invalid_request_error`, and each endpoint words the message its own way.

**`has_more`.** The usual stop signal: a value of `false` ends the loop. Session endpoints leave this field out entirely. On them, a `next_page` of `null` marks the final page.

**Local session and remote session.** Local sessions run on users' machines, and remote sessions run in the cloud.

**Walk.** One pass through the pages of a result. The term matters on `GET /v1/compliance/apps/sessions/local/{session_id}/messages`, where cursors expire 24 hours after the walk began. The clock starts with the walk, so a cursor received late in a long walk has less than 24 hours left.

**Cursor binding.** On that same local session messages endpoint, a `page` cursor belongs to the session and the `order` value (the sort order) for which it was issued. It cannot be carried over to another session or reused after the sort order changes.